`client.beta.files.list` lists a Claude Managed Agents session's output files when it is given a `scope_id`, the filter that narrows results to one session. The SDK call passes the `managed-agents-2026-04-01` beta in `betas` alongside that filter. The matching Files API request is `GET /v1/files?scope_id=...`. In TypeScript:

```ts
await client.beta.files.list({
  scope_id,
  betas: ["managed-agents-2026-04-01"],
});
```